**Annotating a timing log: four timestamps from one Claude API call**

Suppose a trip-planning app records these moments for a Claude API request in which the model thinks before acting. The figures are invented for illustration.

```
sent               0.0 s
first token        0.9 s   (thinking)
tool call starts   7.4 s
last token         8.9 s
output tokens      640     (thinking included)
```

*0.9 s is time to first token (TTFT).* The clock runs from sending the request until the response starts, and the kind of token does not matter. A thinking token ends the interval here.

*7.4 s is time to first visible output.* This response has produced no text, yet the measure still applies. It asks when a person or the application first receives something usable, and the beginning of a tool call qualifies just as an opening word of text would.

*8.9 s is time to finish*, which some call TTLT: the wait for the complete response.

*80 tokens per second is output speed (OTPS).* The window opens at the first token and closes at the last, so it lasts 8.0 s, and 640 ÷ 8.0 = 80. The initial 0.9 s stays out of the calculation, and the thinking tokens stay in.

Those four measures say where a wait comes from. They do not give the verdict alone, because latency is judged per completed task, on the wait the app's users actually feel.

One caution applies when reading someone else's log. A column headed `ttft` might hold the 0.9 or the 7.4, since many people use that abbreviation for the first output after thinking. Check which event the timing code records before comparing the column with anything.